An engineering manager at a logistics company wants her developers to see a short, deliberate list of models when they choose one in Claude Code. She wants her team's usual model at the top and a readable name on each entry.

Claude Code's `modelPicker` setting does this. It lets an organization decide which models developers see under the `/model` command, where Claude Code shows its model list. The setting curates that list with an ordered, labeled set of models, so the organization controls which models appear, the sequence they appear in, and the label on each one. She asks her IT administrator to define the list in `modelPicker`. Anthropic's changelog illustrates the setting with Claude Code managed settings code that adds a labeled list of Amazon Bedrock models.